**Claude, Claude Cowork, Claude Code, Managed Agents: which for what, as a PM?**

Jess Yan, product manager for Claude Managed Agents, splits them by how clear the problem is. For open-ended research and discovery, which she calls "the murky, early-stage exploration where I want an ongoing conversation," she uses Claude and Claude Cowork. Once she has greater clarity on the job to be done, she switches to Claude Code to write and ship a custom agent for that job. The agent itself is built on Claude Managed Agents, Anthropic's suite of composable APIs for building and deploying cloud-hosted agents. Yan described this as her own workflow in the claude.com article "Product development in the agentic era."